**How the CLI's `continue` key is written in Python hooks**

The CLI process that the Claude Agent SDK for Python communicates with receives a hook output key named `continue`. Python hook callbacks are meant to use a slightly different name, with an underscore at the end, and the SDK strips that underscore on its own while passing the value along. The name to put in the returned dictionary is therefore `continue_`.

```python
return {"continue_": False, "stopReason": "Check failed"}
# the key reaches the CLI as "continue"
```